Counsel for a restaurant supply distributor reads a subpoena asking for sweeping categories of records, several of which seem unrelated to the lawsuit behind it. He wants a disciplined way to test its reach.

The scope analysis in the subpoena-triage skill of Anthropic's claude-for-legal litigation-legal plugin has Claude ask three questions. First, do the requested categories map to actual documents the company plausibly has? Second, is any category a fishing expedition, meaning overbroad and untethered to the claims or defenses of the underlying case? Third, what place-of-compliance or geographic limits apply?

Claude answers the third question by applying the forum's rule, which it researches before the analysis, because the limits differ for trial, document and deposition subpoenas. Counsel receives a relevance assessment by category to review.